**Skipping the Read step after viewing a file in the shell**

Viewing a file through a shell command can be enough for Claude Code to let Claude edit it. The command has to target a single file, use no pipe or redirect, and print some of the file's text; a search with no matches leaves the read requirement in force. Qualifying commands are `rg`, `grep`, `egrep`, `fgrep`, `head`, `tail`, `sed -n 'X,Yp'`, `cat`, `nl`, `bat`, and `batcat`. A view of this kind stands in for the Read that the Edit tool's read-before-edit check would otherwise require.